The MyChatBot connector for Claude handles outgoing messages at two scales: it can send a single customer a message on their channel, or it can launch an outreach campaign to a whole audience. According to MyChatBot's marketplace listing, Claude previews exactly who it will reach and waits for the user's approval before anything sends.